**Displaying a session's advice in a dashboard**

A dashboard that shows the advice given during a Claude Managed Agents session has to read the session's event stream, where advice arrives as thread events. Logic written for `advisor_tool_result` blocks fits the Claude API's beta advisor tool and does not apply here. The settings panel is shorter as well, since `caching`, `max_tokens` and `max_uses` are not available. Both points describe the Managed Agents advisor, enabled through the `advisor` member of an agent's `multiagent` block.